Tomás reviews code for a desktop assistant that can be pointed at models from several vendors. A teammate asks why a message carrying a function's output cannot also carry one sentence of explanation, since the restriction looks arbitrary to him.

The assistant is a Model Context Protocol (MCP) client that supports sampling, the feature that lets a server request a model generation through the client. The restriction exists for compatibility. Some provider APIs give tool results a dedicated role: OpenAI has the "tool" role and Gemini has the "function" role. MCP sampling therefore requires that a user message with `tool_result` blocks contain nothing else, with no text, image or audio alongside.

Tomás also tells his teammate that sampling is deprecated as of protocol version 2026-07-28. Existing implementations SHOULD move to direct integration with LLM provider APIs, and new ones SHOULD NOT adopt sampling.